**Q: I'm new to Anthropic's commerce-agents repo and was wondering how the morning digest script knows which store it's reporting on, who it's acting as, and what "today" means. Is that configurable?**

Yes. Three environment variables set the session that `run_morning_digest.py`, the unattended merchant digest script, runs as:

| Variable | Default |
|---|---|
| `MERCHANT_ID` | `acme-retail`, the retail example's mock merchant |
| `MERCHANT_OPERATOR` | `scheduled-digest` |
| `MERCHANT_TIMEZONE` | unset |

When `MERCHANT_TIMEZONE` is unset, the local date of the machine running the script counts as today. That matters because the script asks the agent what needs attention today. With none of the three variables set, the session runs for `acme-retail`, as the operator `scheduled-digest`, on the machine's local date.